Astronomer Data Agents, a Claude plugin for Apache Airflow and Astronomer, traces data lineage in both directions, upstream and downstream. Its marketplace listing states that the tracing includes column-level lineage. The plugin also profiles tables and pairs that profiling with data quality scoring. Both functions appear among the key capabilities that the listing names.